`claude.googleapis.com` is Google Cloud's gateway for Claude Models on Google Cloud (Anthropic managed). It handles each request in three steps:

1. It checks the caller's Google Cloud credentials.
2. It checks that the caller holds the IAM permission that the request needs, and Google Cloud answers with an HTTP 403 error if not.
3. It forwards the request to Anthropic, which validates it.